Wen is translating a teammate's Google Cloud script for a project that runs on Claude Platform on AWS. The original put a workspace ID in the middle of the URL. The AWS address has no such slot, and Wen cannot tell where that value belongs.

On Claude Platform on AWS, the workspace is named in a header. A request to List Events, the Claude Managed Agents beta endpoint that returns a session's events, sends `anthropic-workspace-id` with the AWS workspace's ID:

```bash
curl https://aws-external-anthropic.$AWS_REGION.api.aws/v1/sessions/$SESSION_ID/events \
    -H 'anthropic-version: 2026-10-21' \
    -H 'anthropic-beta: managed-agents-2026-04-01' \
    --aws-sigv4 "aws:amz:$AWS_REGION:aws-external-anthropic" \
    --user "$AWS_ACCESS_KEY_ID:$AWS_SECRET_ACCESS_KEY" \
    -H "x-amz-security-token: $AWS_SESSION_TOKEN" \
    -H "anthropic-workspace-id: $ANTHROPIC_AWS_WORKSPACE_ID"
```

The last line carries the workspace. Wen stores the ID in `ANTHROPIC_AWS_WORKSPACE_ID` and leaves the URL path as `/v1/sessions/$SESSION_ID/events`.